**Choosing a value for srt's `network.ambiguousRequestTarget`**

A request target is ambiguous, for the proxy in the Anthropic Sandbox Runtime (srt), when normalising it yields another path than the client spelled. Normalising resolves dot segments and `%2e`, reads `\` in the path as `/`, and collapses a run of leading slashes to one. Upstream servers read such spellings differently, so a policy that judged one reading can be got around through another.

**Keep `"refuse"`, the default,** if such requests need not pass. They get 400 with `X-Proxy-Error: ambiguous-request-target` before the library callback `filterRequest` is asked. Nothing is forwarded, and a violation is recorded.

**Choose `"asSpelled"`** to forward the client's spelling, accepting that `filterRequest` must hold for every reading an upstream may make. `/public/../admin` is `/admin` to a server that resolves it, while `/admin/../public/x` is under `/admin/` to one that does not. The callback's second argument supplies `requestTarget`, `normalizedRequestTarget` and `requestTargetIsAmbiguous`, so it can refuse such targets itself. `request.url` has dot segments already resolved and is not the spelling. This mode needs Node, or Bun 1.4 or later.

**Choose `"normalize"`** to forward the normalised target, at two costs. A signature covering the path no longer verifies, and an upstream that takes paths literally, such as an object store where `a/../b` is a key, acts on another resource than the client named.

Some behaviour is common to all three modes. A `#` fragment is cut off first, though `%23` is data and stays. `//` after the first segment, `%2F`, `;` parameters, dots in the query and an empty query are not ambiguous. A target that is not origin form, an absolute `http(s)` URI, or `*` for `OPTIONS` gets 400 and a violation, as does one with bytes that are not UTF-8.